**Q: I figured enabling Zapier actions works like ticking boxes: ask for one, get one. Is that how `enable_zapier_action` behaves?**

It doesn't, and the build-connector skill in Anthropic's small-business plugin warns about exactly this: "Enabling does not behave like a menu." A call to `enable_zapier_action` with no action named turns on every action the app has, including delete, send-email and raw API request. Naming an action doesn't guarantee a single result either, since enabling one action can switch on a related bundle. Asking for one "find" action may enable four. For that reason the skill reads back what is on after every enable call and disables whatever the scope didn't name.